Inside a Safety Case from Enterprise Frontier Safeguards (EFS, in beta) you find identifiers and details such as status, timestamps, policy categories, and any enforcement action taken. It also carries references to the related Transcripts, which are readable copies of prompts and responses. The prompt and response text itself isn't in the Safety Case, so a reviewer who needs it turns to the referenced Transcript.